**Q: I always assumed the Claude API throws an error if my image is too big for the model. I sent a huge screenshot and got a normal answer back. What happened?**

Your screenshot was probably scaled down. In the Claude Messages API, the `transformations.oversized_image` setting on an image block decides what the server does when that image exceeds the model's maximum image size. Its default value is `"downsize"`, which shrinks the image to fit. The request goes through, but the model observes different dimensions from those you sent, and you aren't told about the change.

Omitting the field behaves the same as adding this to the image block:

```json
"transformations": {"oversized_image": "downsize"}
```

The only other value is `"error"`, which rejects the request with a 400 error instead of resizing.